The Proactive output style in Claude Code has Claude start work right away and make assumptions about routine decisions, but its instructions carry an exception. They tell Claude to check with you in the conversation before an action that deletes data or changes a shared or production system. This check is an instruction that Claude follows, not a guarantee, and it is separate from Claude Code's permission prompts.